# Code review: a Claude apps gateway config change

This pull request edits `gateway.yaml`, the file that configures the Claude apps gateway. The organization signs in with Entra app roles and wants WebFetch blocked. The proposed lines are:

```yaml
oidc:
  groups_claim: groups
session:
  jwt_secret: pasted-secret-value
managed:
  policies:
    - match: {}
      cli:
        availableModels: [claude-sonnet-4-6, claude-haiku-4-5]
        permissions:
          allow: [Read, Grep, Edit]
```

**`groups_claim`.** For Entra app roles the value should be `roles`. Had the provider been Google, the setting to add would be `extra_auth_params: { access_type: offline, prompt: consent }`.

**`jwt_secret`.** Please take the literal out of the file. Generate a value with `openssl rand -base64 32`, store it in the environment, and reference it. If the token lifetime needs setting, the key is `session.ttl_hours`.

**`permissions`.** Each managed policy combines a `match` with a `cli` block, and `{}` is the catch-all. Leaving WebFetch out of `allow` doesn't block it, because `allow` merely auto-approves what it lists. A `deny` rule does the blocking.

**`availableModels`.** Add `enforceAvailableModels: true`. It confines the Default picker option to each policy's `availableModels` in place of the built-in default, which prevents a 400 when someone picks Default. A group policy such as `match: { groups: [contractors] }` inherits the key from the catch-all.

Suggested revision of the same lines:

```yaml
oidc:
  groups_claim: roles
session:
  jwt_secret: ${GATEWAY_JWT_SECRET}
managed:
  policies:
    - match: {}
      cli:
        availableModels: [claude-sonnet-4-6, claude-haiku-4-5]
        enforceAvailableModels: true
        permissions:
          allow: [Read, Grep, Edit]
          deny: ["WebFetch"]
```